`/claude-api hillclimb` is the claude-api skill workflow for hill-climbing on an eval, meaning working to raise a Claude app's score on it. It comes after the eval and a baseline score exist. When `/claude-api build-eval` hands over its result and the user's reason for wanting the eval was to hill-climb, it points the user to this command.